**No model entries to edit**

A cloud administrator at a game studio wants skill scanning in Claude Desktop on third-party (3P) to keep its 100 KB and 400 KB limits. The method is to set `supports1m` to `false` on entries in `inferenceModels`, but her studio uses model discovery and she never wrote those entries.

With model discovery, she first lists every model that the studio offers in `inferenceModels`. Then she sets `supports1m` to `false` on each Claude Opus 5.5 and Claude Sonnet 5.5 entry, and on each Claude Opus 5.6 and Claude Sonnet 5.6 entry before computers update to 19.56994.0 or later.

Because the studio runs a gateway, she has a second route. The gateway can return this in its model list for Claude Opus 5.5, Claude Sonnet 5.5, Claude Opus 5.6, and Claude Sonnet 5.6:

```
supports_1m: false
```